After a video container is resized in a Zoom Windows Meeting SDK Custom UI app, the video elements inside it need new positions. The place to recompute those positions and redo the layout is `onLayoutNotification(RECT wnd_client_rect)`. Mouse and keyboard input takes a separate path: the SDK's child HWND receives those window messages, and they are forwarded to the app through `onWindowMsgNotification(UINT uMsg, WPARAM wParam, LPARAM lParam)`. The Zoom plugin's Virtual Method Implementation Guide documents both callbacks as members of `ICustomizedVideoContainerEvent`.